Tokens, tool calls and elapsed time for a background task (anything tracked outside the main turn) are reported by the Python Agent SDK as three integers under the keys `total_tokens`, `tool_uses` and `duration_ms`. The structure holding them is named `TaskUsage`. Because it is a TypedDict, the values are read with square brackets rather than attribute access.

```python
def summarize(usage: TaskUsage) -> None:
    print(usage["total_tokens"], usage["tool_uses"], usage["duration_ms"])
```